**Decision guide: which memory primitive fits a forgetful Managed Agent**

Anthropic's "Agents that remember" workshop takes a Managed Agent that loses everything between sessions and adds two memory primitives in turn. Its declared purpose is to teach participants which lever to reach for when an agent of their own forgets.

**If something told in one session must be available in a later one,** use a memory store. This is the primitive the workshop adds first, for cross-session persistence. A memory store is a persistent, filesystem-like store that the agent can both read from and write to across sessions.

**If two sessions need the same memory,** attach one store to both. Sessions that have the same store attached share its contents.

**If the agent should get better from its own transcripts,** the workshop turns to the Dreaming Service, its second primitive.

**If the choice is a memory store, pick a way to create it.** The preview `ant` CLI takes a name and a description. The workshop's example saves the returned ID in `MEM`:

```bash
MEM=$(ant beta:memory-stores create --name "cwc-memory" \
  --description "My CwC attendance and resources" --format json | jq -r .id)
echo "MEM=$MEM"
```

The Console route is the page `https://platform.claude.com/workspaces/<workspace>/memory-stores`, where the **New Memory Store** button asks for those two fields. The store can be found afterwards by searching for its ID or for the name "cwc-memory".